Computer use on macOS 15 or later works in background windows by default, so the user can keep using the computer while Claude runs a task. Claude doesn't take over the pointer or keyboard, and it generally waits if the user is in the middle of typing. The first time in each session that a task needs the full screen, Claude asks permission before taking over. Computer use lets Claude operate apps in Claude Cowork and Claude Code, and is in beta in Claude Desktop for Pro, Max, and Ultra plans.